Quiz, translation, and link cards in the Claude apps for iPhone and Android are generally available on four plans: Free, Pro, Max, and Team. The latest version of the app is needed to get them. These cards are a way for Claude to answer, matching the cards on claude.ai, and Anthropic's changelog announcement described them as rolling out.